Any process on a VM can act as that VM's identity, so every permission the identity holds is open to all of them. This matters when the self-hosted Agent Proxy for Claude Code relies on a secret manager other than AWS Secrets Manager or Google Cloud Secret Manager. Read access to exactly the secrets the proxy needs is all that the identity should have. The VM's own identity, limited this way, is the required sign-in for the root script that copies those secrets into files for the proxy.